**Lab exercise: a first message to Claude from GKE with Workload Identity (Python SDK)**

This lab assumes a pod whose Kubernetes service account is bound to a Google service account, plus an Anthropic federation rule that matches that account's `sub` and `email` claims. Workload Identity Federation (WIF) turns the pod's Google identity token into Claude API access.

*Part 1: inspect the token.* From inside the pod, run:

```bash
curl -sS -H "Metadata-Flavor: Google" \
  "http://metadata.google.internal/computeMetadata/v1/instance/service-accounts/default/identity?audience=https://api.anthropic.com&format=full" \
 | jq -rR 'split(".")[1] | gsub("-";"+") | gsub("_";"/") | @base64d | fromjson'
```

Which three claims do you confirm? Answer: `iss` equals `https://accounts.google.com`, `aud` equals `https://api.anthropic.com`, and `email` agrees with the federation rule.

Why does the URL carry `format=full`? Answer: it causes the metadata server to put `email` in the token. Tokens that lack this claim are the leading Google Cloud-side cause of failed exchanges.

*Part 2: send a request.* Set the environment variables named below, then run:

```python
import os
import anthropic
import google.auth.transport.requests
import google.oauth2.id_token
from anthropic import WorkloadIdentityCredentials

AUDIENCE = "https://api.anthropic.com"


def fetch_google_identity_token() -> str:
    request = google.auth.transport.requests.Request()
    return google.oauth2.id_token.fetch_id_token(request, AUDIENCE)


client = anthropic.Anthropic(
    credentials=WorkloadIdentityCredentials(
        identity_token_provider=fetch_google_identity_token,
        federation_rule_id=os.environ["ANTHROPIC_FEDERATION_RULE_ID"],
        organization_id=os.environ["ANTHROPIC_ORGANIZATION_ID"],
        service_account_id=os.environ["ANTHROPIC_SERVICE_ACCOUNT_ID"],
        workspace_id=os.environ.get("ANTHROPIC_WORKSPACE_ID"),
    ),
)

message = client.messages.create(
    model="claude-opus-5-6",
    max_tokens=1024,
    messages=[{"role": "user", "content": "Hello from GKE"}],
)
print(next(block.text for block in message.content if block.type == "text"))
```

What is passed to `identity_token_provider`? Answer: the function `fetch_google_identity_token` itself, with no parentheses, so that the SDK can call it. `WorkloadIdentityCredentials` is imported from `anthropic` and goes to the client through its `credentials` argument.